To tell whether a Team or Enterprise organization has saved a content selection for Cowork monitoring, look at **Content capture** in the Cowork item under **Monitoring** in **Organization settings > Data and privacy**. A saved selection is marked with a badge reading **Set by admin**. The distinction matters for devices: until a selection is saved, Cowork sessions that follow the device-level `otlpContentCapture` key take their OpenTelemetry event content from that key and nothing else.